**Reading a request log from the Managed Agents vault endpoints**

An engineer inherits a service that calls the beta Claude Managed Agents API over raw HTTP. A vault there is a container of secrets, and a credential is one secret inside it. The log records only methods and paths, with IDs replaced by placeholders:

```
1  POST /v1/vaults
2  POST /v1/vaults/{vault_id}/credentials
3  POST /v1/vaults/{vault_id}/credentials/{credential_id}/mcp_oauth_validate
4  GET  /v1/vaults/{vault_id}/credentials
5  GET  /v1/vaults
6  POST /v1/vaults/{vault_id}/credentials/{credential_id}/archive
7  POST /v1/vaults/{vault_id}/archive
```

Lines 1 and 2 are `POST` requests to collection paths, so they create: CreateVault, then CreateCredential inside that vault. Line 3 is McpOauthValidate, which validates an MCP OAuth credential and is recognizable by the `/mcp_oauth_validate` suffix on the credential's path.

Lines 4 and 5 use `GET` on the same two collection paths, which makes them listings. Line 4 is ListCredentials for one vault, and line 5 is ListVaults.

The last two lines end in `/archive`. Line 6 is ArchiveCredential and line 7 is ArchiveVault, and both are sent as `POST`.

The log omits headers, so the engineer checks the client configuration against what all seven requests must carry:

```
anthropic-beta: managed-agents-2026-04-01
anthropic-version: 2026-10-21
x-api-key: <key>
```

The version shown is an example value. The API key may travel as `Authorization: Bearer <key>` in place of `x-api-key`. Had the service used an SDK, calls under `client.beta.vaults.*` would have received the beta header automatically.